**A teammate told me that my request to delete an organization invite has to carry a version header or the Claude API won't take it. Is that right, and what value would I put there?**

Your teammate has in mind `anthropic-version`, but on the Claude API's Delete Invite endpoint (`DELETE /v1/organizations/invites/{invite_id}`, which removes a pending invite) that header is optional. It takes a string. If you choose to send it, Anthropic's example request for this endpoint uses the value `2026-10-21`:

```bash
curl https://api.anthropic.com/v1/organizations/invites/$INVITE_ID \
    -X DELETE \
    -H 'anthropic-version: 2026-10-21' \
    -H "Authorization: Bearer $ANTHROPIC_API_KEY"
```